**Q: Odd one. My custom tool was still running, someone interrupted the session, and now there's a result for that call that my code never sent. Should I still post my real result? This is Managed Agents on Amazon Bedrock.**

Don't post it. In the beta Managed Agents API on Amazon Bedrock, the server is allowed to close a custom tool call before the client has answered, and an interrupt is one example of when it does so. You can recognize this by what you saw: a result for the `agent.custom_tool_use` event's id, not sent by your client, appears on the thread that made the call.

At that point the call is finished. If the tool hasn't started, don't start it. If it's running, stop it. Send nothing further for that id. This holds whether or not the event carried `evaluated_permission`.